Whether a new Managed Agents (beta) session follows an agent's newest version, stays on a fixed one, or adjusts the configuration depends on the shape of one value. Passing just the ID, like `"agent_abc123"`, gets the latest version. Fixing the version takes `{type: "agent", id, version}`, and session-only changes take a `{type: "agent_with_overrides", id}` object plus the fields to override. Each shape goes in the `agent` parameter of `client.beta.sessions.create` in Python and TypeScript.